**What does the first review from the Cookbook's scheduled reviewer look like as data?**

In the Claude Cookbook recipe "Build a scheduled repository reviewer" (Claude Agent SDK, Python), it's a JSON object with three required fields: `review_id`, `verdict` (only `ok` or `concerns`) and `findings`. Each finding requires `id`, `file` and `summary` strings. Later runs name those finding ids to prove continuity.

```python
VERDICT_VALUES = ["ok", "concerns"]
FINDING_SCHEMA = {
    "type": "object",
    "properties": {
        "id": {"type": "string"},
        "file": {"type": "string"},
        "summary": {"type": "string"},
    },
    "required": ["id", "file", "summary"],
}
FIRST_REVIEW_SCHEMA = {
    "type": "object",
    "properties": {
        "review_id": {"type": "string"},
        "verdict": {"type": "string", "enum": VERDICT_VALUES},
        "findings": {"type": "array", "items": FINDING_SCHEMA},
    },
    "required": ["review_id", "verdict", "findings"],
}
```